Reconnecting one Zoom media stream independently of the others is possible when audio, video, transcript and screen share each run on a dedicated WebSocket next to the signaling (control) socket. Better reliability and fault isolation are the other two advantages claimed for this layout. The partner-built Zoom plugin for Claude, hosted in anthropics/knowledge-work-plugins, recommends the arrangement for Zoom RTMS and calls it Split Mode.